**I'm adapting the usual self-hosted sandbox setup steps for Google Cloud. Which ones drop out, and can I forget about `ant` entirely?**

Three steps from the Claude API flow drop out for Claude Managed Agents (beta) on Claude Models on Google Cloud (Anthropic managed): generating an environment key, installing the `ant` CLI on the worker host, and starting the `ant` worker. In their place, you start a worker that you wrote yourself and give it the environment ID.

You still need a client on your own machine, either the `ant` CLI or the SDK. Reading queue stats and creating sessions happen there, not on the worker host. Those calls use the platform's credentials instead of a Claude API key.